# Questions and answers: what Claude for M365 records about interrupted work and older versions

**What does the add-in record while a tool call is running?**
Claude for M365 writes a crash-detection record to the IndexedDB database `claude-office-inflight`, one for each add-in pane running a tool call. The record has a random pane ID, the conversation's ID, the Office app and its version, the start time, the tool's name, the identifier of the add-in build, and whether an extra protection for the scripts Claude runs was on. In Excel, Word, and PowerPoint it adds the document's path or URL, if it had one when the add-in opened. A fixed label replaces the name of a connector's tool or of a tool the add-in lacks. Records are scoped to the device profile, not the user.

**What if the Word pane closes while suggestions are being applied?**
`claude.trackingSwitchedOn`, the marker Claude for Word writes into a document when it turns Track Changes on for a batch, stays until the pane next opens there with write access, which removes it. The same holds if Word does not turn Track Changes off. The add-in also switches Track Changes off only in the same browser profile, at the same path or URL, and less than 10 minutes after the batch started.

**Does `claude-office-snipped-results` contain conversation text?**
Not from current versions, which store only the last sign-out or account-switch time there. Earlier versions also kept conversation parts moved out of Claude's working context in this device-profile database, and those can include document content.

**Does signing out clear old account identifiers from the settings?**
No. Versions from early December 2026 saved the Claude account ID and a one-way hash of the Entra ID object ID last seen on the device. Both stay after sign-out, unused by current versions.